**Two things to answer before leaving Claude Code unattended**

Before walking away from a Claude Code session, respond to the workspace trust dialog and to any project MCP server approval. Either one can hold the session until someone replies. This remains true when tool calls needing approval are being denied automatically through `permissions.denyInsteadOfPrompting` (v2.1.319 and later), because that setting covers neither of these two waits.